A row on the **Sessions** tab of the Claude for Government web portal stands for one active sign-in. It reports three details: the kind of application the sign-in is for, the way it was established (single sign-on or device pairing, for example), and the time it started. The row for the session in use at that moment carries the label **this session**.